**Q: We're just starting our first agent and haven't built any subagents. My guess is that the single agent loop kit isn't meant for us yet. Correct?**

Correct. The README of the single agent loop kit (GitHub repository anthropics/single-agent-loop-kit) says that someone with no subagents yet does not need the kit, which exists to move a multi-agent system toward one agent loop. Its advice for your situation has three parts: start with one loop, read `reference_loop/loop.py`, and add tools and skills as testing shows you need them. That file is a small single agent loop meant to be read and copied from, with features such as parallel tool batches, skills on demand and budgets.